To find out who engaged, Claude can track Amplify links, and it can also boost a social media post to Slack. These two tasks run through the Ordinal connector, which lets Claude work in a user's Ordinal workspace. Among the tools in its Claude marketplace listing, `ordinal_list_amplify_links` and `ordinal_list_amplify_engagers` are named for Amplify, while `ordinal_list_slack_boosts` is named for Slack boosts.